**Do style prompts carry over when upgrading to Claude Sonnet 5? We generate long newsletters and our readers know the voice.**

Don't assume they carry over unchanged. As with any new model, the prose style of long-form writing might shift on Claude Sonnet 5. A product that depends on a particular voice should re-evaluate its style prompts against the new baseline and adjust them where the output has drifted.

If your newsletter voice is warmer or more conversational than what you're getting, you can add an instruction such as:

```text
Use a warm, collaborative tone. Acknowledge the user's framing before answering.
```

Keep the steering in the prompt. Setting `temperature`, `top_p`, or `top_k` on Claude Sonnet 5 returns a 400 error, so system-prompt instructions are the way to guide tone and variety.